Specialist subagents in Claude Managed Agents (beta) should stay within a narrow job and return reports of a known shape. A reviewer looks only at the files it is pointed at and gives file:line, the triggering interleaving and a suggested fix, or states plainly that it found nothing. Both the boundary and the format go in the agent's `system` prompt. Here is a test writer's, in Python:

```python
system="Write focused tests for the behavior you are given, run them with the command you are given, and report pass/fail, the relevant output, and the paths of files you added. Do not edit non-test code; if the code under test looks wrong, report that instead."
```